**Sanitizing messages and protecting credentials in a Zoom chat integration**

Never hardcoding credentials, and keeping them in environment variables instead, is one rule for a Zoom Team Chat integration. A second concerns message text: cap it at 4096 characters and strip out control characters. A third applies to JIDs, identifiers such as the `toJid` value in a webhook payload, whose format should be checked as `user@domain` or `channel@domain`. All three appear among the security best practices of the Zoom plugin's build-zoom-team-chat-app skill, in Anthropic's knowledge-work-plugins repository.